**Q: Do I need to prompt "now do the next step" after every round of browser results, or script the sequence myself?**

Neither is part of the loop. With the browser use tool (`browser_toolset_20260801`) on a supported model such as `claude-opus-5-6`, Claude chooses the next move by reading what you returned: page text, accessibility trees (the page's structure), screenshots and tab state. If it needs more, its response contains further member tool calls, like another `read_page` or a `left_click`, which you run and answer in the same way. Otherwise it writes a text response for the user. Your application's job is to keep executing calls and returning results until that text answer arrives.